A higher version number didn't guarantee a longer life among the Haiku models on the Claude API. The older model, Claude Haiku 3 (`claude-3-haiku-20240307`), ran until April 20, 2026, after a deprecation notice on February 19, 2026. The newer one, Claude Haiku 3.5 (`claude-3-5-haiku-20241022`), got its notice earlier, on December 19, 2025, and was already retired on February 19, 2026. Whichever of the two an application used, Anthropic's recommended destination is `claude-haiku-4-5-20251001`.